# The Token Count endpoint of the Claude API

A developer sometimes needs to know how large a request is before asking Claude to answer it. The Claude API's Token Count endpoint, `POST /v1/messages/count_tokens`, serves that purpose. It measures a Message in tokens, with tools, images, and documents included, and it does not create the Message. The reply is a `MessageTokensCount` object whose `input_tokens` field totals the tokens across the messages, the system prompt, and the tools.

**Headers.** Three headers are defined for the endpoint, each an optional string: `anthropic-version`, `anthropic-user-profile-id`, and `anthropic-workspace-id`.

**Body.** Two parameters form the core of the request: `messages`, an array of MessageParam objects that holds the conversation, and `model`, which names the model. Seven more are optional:

- `cache_control`
- `output_config`, which holds output options such as the output format
- `speed`
- `system`
- `thinking`
- `tool_choice`
- `tools`

**Messages.** Every entry in `messages` must be an object that has both a `role` and a `content`. The array can be as short as one `user` message, or it can hold several `user` and `assistant` messages. One request may contain at most 100,000 messages.

A minimal call looks like this:

```bash
curl https://api.anthropic.com/v1/messages/count_tokens \
    -H 'Content-Type: application/json' \
    -H 'anthropic-version: 2026-10-21' \
    -H "Authorization: Bearer $ANTHROPIC_API_KEY" \
    -d '{
          "model": "claude-opus-5-5",
          "messages": [{"role": "user", "content": "Hello, Claude"}]
        }'
```

The request returns a count for this single greeting, and no reply from `claude-opus-5-5` is generated.